For customer records, Anthropic's small-business plugin treats HubSpot, Monday.com, Salesforce and Zoho CRM as equals in its CRM category, and it does the same with Apollo and Clay for lead data and enrichment. Microsoft 365 shows up twice, beside Gmail for mail and beside Google Drive for files. Google Calendar is the one calendar entry, and Zoho Desk is the one support entry. All six groupings are set out in the plugin's connector-neutrality file.